Cutting a deck to a five-slide executive summary, moving the risks slide ahead of the timeline, or restyling the entire presentation are changes that reach beyond one part of one slide. Identify the slides by title or number, since Claude is designed to leave the others untouched. In Claude Slides, requests like these go in the conversation that sits beside the deck.